Before approving a budget, the owner of a ferry-ticket business asks her contractor a direct question: if passengers can log in with their Claude accounts, is that a finished product the booking site can lean on through the busy season?

The contractor's answer is cautious. Sign in with Claude is a Beta Service, meaning prerelease software. Its endpoints, such as `https://auth.claude.com/oauth/authorize`, its parameters and its behavior can all change during the beta, and it might not be suitable for production use.

The owner also asks which terms apply. The service is provided under the business's agreement with Anthropic, such as the Commercial Terms of Service (https://www.anthropic.com/legal/commercial-terms), and under the Service Specific Terms (https://www.anthropic.com/legal/service-specific-terms). They decide to keep the site's current login, try Claude sign-in on a test deployment first, and reserve contractor hours for changes.